A comps table showing one company without peer context is "incomplete for any banking use case," says the Investment Banking / M&A reference of S&P Global's tear-sheet skill. Peers come from the user first, one column each; failing that, Claude is instructed to find 3-5 public peers through the competitors tool and retrieve both multiples and operating metrics for them. A fallback applies only after peer queries have been tried: display the company's multiples alone and name selected peers underneath. These rules govern Trading Comps, which the skill, kept in anthropics/financial-services, skips when the profiled company is private.